An editor at a trade newsletter reads a finished research brief and wants to check which searches produced it, even a week later when she reopens the conversation.

In the Chat SDK × Claude Managed Agents quickstart (anthropics/claude-quickstarts), every research turn ends with a kept tool-call trace. It is a message fenced as a `tools` code block, and the page renders it as a collapsible list. On replay the trace is re-derived from the session's event log, which is why the editor still finds it when she returns. The code for it is `toolsFence` in `src/brief.ts`.

The turn also closes with a card titled "Brief ready", written as a Chat SDK JSX card in `src/card.tsx`. In the browser the page takes the card's web fallback and renders it as a styled card.